**Claude Opus 5 and restrictive code review prompts**

Claude Opus 5 might follow a restrictive code review instruction literally. If the prompt says "only report high-severity issues" or "be conservative," the model may report less as a result. The recommended pattern splits the work in two: ask Claude Opus 5 to report everything it finds, then filter those findings in a separate pass.